A user who sees "Claude Enterprise" in their profile where "Standard" or "Premium" used to appear has lost nothing in the change. Conversation history, projects, memories and uploaded files are all kept, and active Claude Code sessions are left unchanged. The relabeled seat, a temporary loss of access at transition and a required logout and login are the only things end users encounter from Anthropic's Claude Enterprise seat migration.